**Q: Getting a 400 from the Claude API that mentions the workspace header. How do I tell whether I forgot it or sent something wrong?**

Both problems return a 400 `invalid_request_error`, so read the message text.

If it says "anthropic-workspace-id header must be a valid workspace ID.", the header arrived but its value is malformed. Copy the ID from the **ID** column on the Claude Console's Workspaces page.

If it says "This API key is not scoped to a workspace, so this request must include the anthropic-workspace-id header with the ID of the workspace to use.", your Developer API key is scoped to the organization and the header is missing. Fix that either by adding `anthropic-workspace-id` to the request or by using a key that is scoped to a workspace.